`Anthropic::AWSClient` is the Anthropic Ruby SDK's client for Claude Platform on AWS, and it is available in beta. The class is part of the main `anthropic` gem and requires the `aws-sdk-core` gem. To give it a workspace ID, pass `workspace_id:` to the constructor or set the `ANTHROPIC_AWS_WORKSPACE_ID` environment variable.

```ruby
client = Anthropic::AWSClient.new(workspace_id: "your-workspace-id")
```